The Legal Builder Hub cold-start interview, in the anthropics/claude-for-legal repository, sorts tooling comfort into three levels. A builder writes their own skills, a tinkerer edits what's installed, and a just-make-it-work user wants it to work out of the box. The level changes what is recommended. Builders get the raw registries and the `/legal-builder-hub:skills-qa` framework, while just-make-it-work users get a curated, working pack.